The Anthropic account team is the contact for questions about the Anthropic agreement when a customer uses Claude via AWS AI Factories. Its role here concerns the agreement between that customer and Anthropic. Service issues follow another path for AWS AI Factories customers, who bring them to AWS Support or to their AWS account team.